**Q: We're going to have a lot of agents in Claude Managed Agents, and I'd love to tag each with a team and a ticket number. Is there somewhere to put my own labels?**

The optional `metadata` parameter does this. On the Create Agent endpoint (POST `/v1/agents`, in beta under the `managed-agents-2026-04-01` value of the `anthropic-beta` header), it accepts arbitrary key-value pairs whose values are strings:

```json
"metadata": {"team": "billing", "ticket": "4821"}
```

An agent can carry up to 16 pairs. A key may be as long as 64 characters and a value as long as 512. Because the map holds strings, write a ticket number in quotes, as shown above.